When a workflow program in Claude Managed Agents (beta) calls for three agents to read contracts, each of the three needs somewhere to work and something to work on. The program, which an agent wrote to coordinate many agents, supplies the prompts. The server supplies the separate workspaces, creating them as the workflow requires. Each of those workspaces is a session thread, one for every agent in the workflow run.